You get a single chance to see the secret that authenticates a confidential OAuth app for signing in with Claude (beta), so copy it as soon as the Claude Console shows it. The value belongs on the server that you run and should never be placed in source code. To generate it, open the app's **Client authentication** tab and click **Create client secret**.